**Q: Which Qonto MCP tools deal with customers, the product catalog, and quotes? I want the exact names.**

Qonto MCP, the integration behind the Qonto plugin in the Claude marketplace, brings a Qonto business account into Claude. Its listed tools for these three areas include six names. For clients there are `create_client`, `get_client`, and `delete_client`. Products have `create_product`. Quotes have `create_quote` and `delete_quote`.

These tools match the listing's statement that Claude, once connected, can manage clients, products, and quotes. Client invoices have their own separately named tools, such as `create_client_invoice`. The listing says that every action runs with the same access you already have in the Qonto app.